**The monitoring agent's intent.md in Stage 6 (Maintain)**

In Stage 6 (Maintain) of the AI-native SDLC playbook, intent.md is the file in which a Claude monitoring agent writes up an incident finding. It uses the same format a person would use in Stage 1 (Plan). The playbook's example opens with a title and an author and status line, then six sections:

```markdown
# Intent: status endpoint 5xx after release 4f2c9e1
Author: monitoring agent (status_5xx_rate, 3 sigma). Status: draft.
## Problem
## Proposed outcome
## Affected users and systems
## Constraints
## Action already taken
## Open questions
```